**Running per-user tools inside the srt sandbox on Windows**

Tools installed under a user's profile can run in the sandbox when their directories are readable and executable. Per-user installs live in `%LOCALAPPDATA%\Programs`, winget packages in `%LOCALAPPDATA%\Microsoft\WinGet`, and npm globals in `%APPDATA%\npm`. Node version managers and pnpm use `%APPDATA%\nvm`, `%APPDATA%\fnm`, `%LOCALAPPDATA%\fnm_multishells`, `%LOCALAPPDATA%\Volta` and `%LOCALAPPDATA%\pnpm`. Others use `go`, `.dotnet`, `%LOCALAPPDATA%\Microsoft\dotnet`, `.bun`, `.deno`, `.jdks`, `pipx`, `miniconda3`, `anaconda3`, `.nuget`, `.rustup` and `.cargo` (minus the denied `credentials` and `credentials.toml`). The sandbox group gets read and execute on these, with no write access, through the profile grant of Anthropic Sandbox Runtime (Windows, alpha).